# When a Claude Code advisor ranks below the main model

A Claude Code session has a main model and can also have an advisor model, which Claude Code attaches to the main model's requests. The attachment depends on rank: the advisor must be at least as capable as the main model. Picking a lower-ranked advisor isn't refused. Claude Code stores the choice, but the main model's requests go out without the advisor.

Selecting Opus 4.8 as advisor in a Sonnet 5.5 session shows the effect:

```text
Advisor set to Opus 4.8
Note: Opus 4.8 is less capable than the current main model (Sonnet 5.5), so the advisor will not activate. Choose a more capable advisor, or switch to a smaller main model.
```

The first line confirms that the selection was kept, and the second explains why it has no effect on the main model.

Interactive sessions can also report the condition as a notification: `Advisor will not activate on the main model (advisor is less capable). Subagents may still use it and may use more tokens · /advisor`. An advisor that is idle for the main model is therefore not necessarily idle everywhere, because subagents may still call on it and consume more tokens.

The ranking has changed across releases. Before v2.1.287, Claude Code attached an Opus 4.8 advisor to a Sonnet 5.5 main model, the same pairing that produces the note above today. Those earlier versions also showed the note for a Sonnet 5.5 advisor over an Opus 4.7 or Opus 4.8 main model, which Claude Code now accepts.